To see peer messaging between Claude agents in isolation, a developer can run a lead and two helpers whose whole job is to say hello through `send_message`, with no domain tool at all. Each agent has a one-line persona and a system prompt filled in from the template "You are {name}, one of 3 agents working together (peers: {peers})." The lead's prompt is built in Python like this:

```python
system=TEAM_SYSTEM.format(name="lead", peers=names[1:])
```

The run ends when the lead produces a one-sentence summary. This three-agent setup is the fixed N-agent team example of the Claude Cookbook's async multi-agent orchestration recipe.